# Untrusted text and the settings that contain it

An agent on Claude Managed Agents (beta) reads material its operator did not write, such as search results and fetched pages. Three settings limit what that material can lead to.

**What comes in.** Results from `web_search` include text from the pages found. Setting `allowed_domains` on the tool to sites you trust to be accurate narrows both the results and the text that reaches the agent. It has no effect on the query, which the search provider receives regardless.

A blocklist is weaker here. Suppose an operator puts `forum.example.org` in `blocked_domains`. That host and its subdomains are blocked, and every other host stays available, including archives, caches, mirrors and related domains that carry the same posts. Naming trusted hosts in `allowed_domains` is the approach to rely on for security.

**What goes out in a URL.** A fetch sends as well as receives: any URL that `web_fetch` opens can carry data to the site it points to. The tool's `allowed_domains` is therefore a security control and should hold only the sites the agent needs.

**What goes out in a request body.** Bodies are often assembled from content the agent has read, so a secret placed in a body is more exposed. For an environment variable credential in a vault (a type not available with self-hosted sandboxes), `injection_location` decides where Managed Agents swaps the real secret in for its placeholder:

```json
{"header": true, "body": false}
```

Spell out both fields. Creating a credential without the object turns on both locations, and an update touches only the fields it includes. Check beforehand that the service reads its key from a header. Header-only injection has a limit of its own: sandbox code can still use the key against each host the credential allows.